**Isn't Claude's context capped at 200k tokens? That's the number I've been designing around.**

That figure applies to some models, but most Claude models have a 1M-token context window, which is the largest size offered. The capacity depends on the model, so check the All models table in the Claude Platform documentation, which gives each model's context window and output limit.

Whichever size your model has, remember what must fit. The context window holds the conversation history plus the new output Claude generates for the turn. It is not an input-only allowance, so a prompt that nearly fills 1M tokens (or 200k on a model with the smaller window) leaves little room for the response.